Client-side fallback has two limits on where it operates. The Messages API is the only API it supports, and during the beta its middleware handles calls to the SDK's beta Messages methods, such as `client.beta.messages.create(...)` and `client.beta.messages.stream(...)` in Python. Managed Agents is outside its reach, so a refused turn there isn't retried on another Claude model by this middleware and must be handled by other means.